A travel planner runs slow fare searches in the background with async tools on the Claude Messages API. The developer adds a chat box by appending the traveler's text straight to `messages`, and the history comes out wrong.

The code came from Anthropic's Python async tool loop tutorial, which sends one user message, at the start. Its results helper assumes that the last message holds only results, and it rebuilds that message:

```python
def add_results(results: list[ToolResultBlockParam]) -> None:
    if last_results:
        messages.pop()
    for result in results:
        last_results[result["tool_use_id"]] = result
    messages.append({"role": "user", "content": list(last_results.values())})
```

Here `last_results` holds the results that no response has followed yet. When it is non-empty, the helper removes the last message and writes a new one from results alone.

To accept more messages, keep the user's text apart from the results. Let the helper build each `user` message, placing the text after the results.